# Retrieving a memory from a memory store (Claude API, beta)

The Claude API organizes memories inside memory stores. A memory is a text document located at a path within its store, and the API represents it as a `BetaManagedAgentsMemory` object. The Retrieve a Memory endpoint, listed among the beta endpoints of the API reference, reads one such object:

```
GET /v1/memory_stores/{memory_store_id}/memories/{memory_id}
```

Two identifiers in the URL select the document, and both are strings. The first, `memory_store_id`, names the store that contains the memory and has the form `memstore_...`. The second, `memory_id`, names the memory itself and has the form `mem_...`.

The path does not appear in the request. A memory is addressed by its ID, and that ID is unaffected when the memory moves to another path. The same rule covers updates and deletions: each of these operations takes the ID. A program that saved a `mem_...` value earlier can therefore keep using it after the path has changed.

A successful call answers with status 200 and a body of this shape, shown here with placeholder values:

```json
{
  "id": "id",
  "content_sha256": "content_sha256",
  "content_size_bytes": 0,
  "created_at": "2019-12-27T18:11:19.117Z",
  "memory_store_id": "memory_store_id",
  "memory_version_id": "memory_version_id",
  "path": "path",
  "type": "memory",
  "updated_at": "2019-12-27T18:11:19.117Z",
  "content": "content"
}
```

The example has ten fields. Three are identifiers (`id`, `memory_store_id`, `memory_version_id`), two are timestamps (`created_at`, `updated_at`), and three concern the text (`content`, `content_size_bytes`, `content_sha256`). The remaining two are `path` and `type`, whose value is `"memory"`.